**Our system prompt template has a line naming whichever Claude model answered last. Harmless, right?**

It is not harmless under preserved thinking, where the Claude API checks that the conversation before a replayed `thinking` block is unchanged. A prompt keyed to the last responder is re-rendered when the model changes, and the new text persists past the switch. A fallback banner breaks things the same way. Breaks triggered by a switch appear as `system_rerendered`, `tool_set_changed`, `tool_schema_changed` or `predecessor_missing`, depending on whether the prompt, the tools or the replayed thinking changed. Timing can hide the problem: on a downgrade, the edit is reported only on the next Claude Fable 5.1 turn, so a quiet response right after the switch doesn't show that the prompt was safe.